**Printing only the failed MCP results**

To debug a remote MCP tool that Claude called through the beta MCP connector, a Go program can skip successful results and dump the raw content of the failures. It needs an error flag and access to the raw content, which are `IsError` and `JSON.Content.Raw()`. Both are available on `anthropic.BetaMCPToolResultBlock`, the type the Anthropic Go SDK uses for an MCP tool's result within `response.Content`.

```go
for _, block := range response.Content {
    if b, ok := block.AsAny().(anthropic.BetaMCPToolResultBlock); ok && b.IsError {
        fmt.Println("mcp error:", b.JSON.Content.Raw())
    }
}
```